**Q: I'm browsing Anthropic's Small Business plugin on GitHub. What is the gotchas.md file under the build-agent skill for?**

It is a reference file cataloguing ways a newly built skill can go wrong. In the repository anthropics/knowledge-work-plugins it sits at `small-business/skills/build-agent/reference/gotchas.md`, and it describes its contents as "Failure modes that produce a skill nobody uses, or one that does damage unattended."

Every gotcha follows one pattern: a short explanation of why it matters, then a bad example and a good example. Ten are covered: re-interviewing the owner, hardcoding the example, gating every step, a vague gate, skipping the test run, generic business language, a shared skill that sends, building a skill that already exists, one skill that's really four, and no fallback.